Moving to the newest Fable model on the Claude API lowers the base price by $2 per MTok (million tokens) on input and by $10 per MTok on output, with no change in token limits. The older rate is $10 input and $50 output, against $8 and $40 for Claude Fable 5.2. Two versions carry that older, higher rate, both with 1M tokens of context and 128K tokens of max output: Claude Fable 5 and Claude Fable 5.1.